A Zoom App is loaded inside Zoom's embedded browser, and its frame gets blocked unless the app's responses permit Zoom to embed it. That permission comes from the `Content-Security-Policy` header with the value `frame-ancestors 'self' zoom.us *.zoom.us`. According to the security guide for Zoom Apps in the Zoom plugin of the anthropics/knowledge-work-plugins repository, this `frame-ancestors` directive is the specific setting that allows the load to happen.